**`models[]` and unrecognized model names**

`models[]` filters usage and cost results by model name. In the beta Usage and Cost Analytics API, a name that the API does not recognize matches nothing. The legacy Claude Enterprise usage and cost reports, such as `usage_report` and `cost_report`, handle the same input differently: they return a 400 error. An integration that relied on that 400 to catch typos loses the signal when it migrates.